**I have working code for classic project usage in the Claude Enterprise Analytics API. What must change to read the new-style projects?**

Point it at `/v1/organizations/analytics/projects`, the endpoint for the new projects experience. The query parameters match those of the classic endpoint, `/v1/organizations/analytics/apps/chat/projects`, so request building mostly carries over. Adjust these parts:

- **ID prefix:** `project_id` begins with `chan_`, where classic IDs begin with `claude_proj_`.
- **Count field:** read `distinct_session_count`, which takes the place of `distinct_conversation_count`.
- **Filter values:** the `project_id` filter on this endpoint accepts only `chan_` IDs.

Any validation that expects the `claude_proj_` prefix needs updating, and so does any parser that requires `distinct_conversation_count`.